**A coding agent dragging along old test output**

After many turns, a Claude coding agent's context is full of test logs from earlier steps. Clearing them makes sense only because the loop is long and the logs are no longer needed. Any change to the history costs prompt cache hits from the edited position forward. If application code alters earlier turns itself, later thinking becomes invalid on models that run the preserved-thinking check, so a client-side prune at natural boundaries needs a gate for such models. The server-side choices on the Claude API are context editing and compaction.